# How to Word a Client Question for CAISey

Anthropic's Claude for Financial Advisors plugin lets Claude put questions to CAISey, CAIS's assistant, through the `ask_caisey` tool. These steps follow the wording rules in the plugin's file providers/cais/ask-caisey.md for a question about a client.

**Step 1: Name the subject and stop there.** The subject is the household, person or account, named as it was handed to Claude. It is the only client detail allowed in the question. Nothing from the meeting, the CRM or the advisor's notes goes in, and neither do circumstances, ages or reasons.

**Step 2: Mark an account as an account.** Put the word "account" after its name, as in "the Vasquez Family Revocable Trust account". The file explains that CAISey otherwise searches its households for the name and finds none.

**Step 3: Use the advisor's voice.** Keep the question plain and polite. Leave out any mention of the plugin, a skill, a schema, Claude, or how the answer will be read. Never ask for terms, disclaimers or disclosures.

**Step 4: Close with the identity request.** This is a fixed ending that asks CAISey to say whom it is answering about, and it is copied word for word. An opening question about a household ends:

> Please name the household you are answering about, and if more than one household matches, list them instead of answering.

An opening question whose subject is an account ends differently:

> Please name the household and the account you are answering about, and if more than one account matches, list them instead of answering.

**Step 5: Shorten the ending on a follow-up.** A follow-up question closes with only "Please name the household you are answering about."